# Decision Guide: Access Settings for the Managed Agents MCP Server

The Managed Agents MCP server in anthropics/claude-quickstarts, at `managed-agents/mcp-server-typescript`, offers two transports: a stdio server and an HTTP server. The questions below lead to the variables that govern access to it.

**Are you running the HTTP server?**
If so, it needs a bearer token of at least 32 characters in `MANAGED_AGENTS_MCP_TOKEN`. Given a shorter token, it refuses to start. The name replaced `CMA_MCP_TOKEN`, which the earlier `cma-mcp` version in anthropics/claude-cookbooks used.

**Is `127.0.0.1` the right address?**
- *Yes:* Leave the default in place. The HTTP server binds `127.0.0.1` unless it is told otherwise.
- *No:* Set `HOST`, and list the public hostname in `ALLOWED_HOSTS`. The server refuses requests whose `Host` header is anything else.

This question needs attention from anyone coming from `cma-mcp`, because that version listened on every interface and the current default is narrower.

**Should the token reach all agents in the workspace?**
- *Yes:* Leave `ALLOWED_AGENT_IDS` unset. The token then reaches every agent in the workspace, as it did in the old version.
- *No:* Set `ALLOWED_AGENT_IDS` to a comma-separated list. The server is then limited to those agents.

The two defaults compare differently with the old version. The network default changed, from every interface to `127.0.0.1`. The default reach over agents did not change, and narrowing it requires setting the new variable.